**Q: We're auditing desk phones and firmware across our Zoom Phone account. What does a read-only token need?**

According to the Classic OAuth Scopes reference in the Zoom plugin (Anthropic's knowledge-work-plugins repository), device and provisioning data can be read with the classic scope `phone:read:admin`, "View all users' phone information". Its associated APIs include List devices, Get device details, List Smartphones, List updatable firmwares and List activation codes. The scope reads provision templates, firmware update rules, and common areas along with their settings. Zoom Rooms are covered from both directions, through List Zoom Rooms under Zoom Phone license, Get a Zoom Room under Zoom Phone license and List Zoom Rooms without Zoom Phone assignment.